# Code Review: A Port of the Synthetic Test Data Notebook

The change under review adapts "Generate synthetic test data for your prompt template", a Claude Cookbook notebook from August 16, 2024. That notebook uses Claude and the Claude API to create synthetic test cases, which are made-up values for a template's placeholders (its variables), so that a prompt template can be evaluated and improved.

Submitted Python:

```python
import anthropic

CLIENT = anthropic.Anthropic()
generation_prompt = "Output a test case for this template."
```

**Comment 1: setup.** Your key lives in a `.env` file, but nothing here loads it. The notebook installs `python-dotenv` and calls `load_dotenv()`, which picks up `ANTHROPIC_API_KEY` from `.env` when that file exists. It also fixes the model in a constant. Please match it:

```python
%pip install -q anthropic IPython python-dotenv
```

```python
import re
import anthropic
from dotenv import load_dotenv

load_dotenv()
CLIENT = anthropic.Anthropic()
MODEL_NAME = "claude-sonnet-5-5"
```

**Comment 2: the generation prompt.** The one-line prompt asks for output immediately. Both of the notebook's data-generation prompts begin with context about the situation. Before any test case is written, they have Claude think carefully through each variable's specs individually and through the user's prompt template as a whole. Add the context and the planning step.

**Comment 3: coverage.** A full port needs all four groups of functions that the notebook includes: variable extraction from templates, example block construction, test case generation, and iterative refinement of the results. This change begins only the generation piece, so the other three are still to be written.